**Q: My tooling already emits proper JSON, but every `ant` example I find has bare keys. Must I convert to that style?**

There's no need. For structured fields, Anthropic's `ant` CLI accepts two syntaxes in a flag value: strict JSON, and relaxed YAML with unquoted keys. These two beta commands make the same Claude API request:

```sh
ant beta:agents create --name "My Agent" --model '{"id": "claude-sonnet-5-6"}'
ant beta:agents create --name "My Agent" --model '{id: claude-sonnet-5-6}'
```

Generated JSON can go in as it is, and the relaxed form saves typing when a person writes the command. Scalar fields need neither syntax, because they map directly to flags: `--name "My Agent"` sets the agent's name as a plain string.